Once Claude Sonnet 5.5 has more than one tool available, the application has to route each request to the right Python function and pass along the right arguments. A weather request becomes `weather(tool_use_block.input["location"])`, while a headline request becomes `news(tool_use_block.input["topic"])`. A name matching neither is answered with `{"error": "Unknown tool"}` in the Claude Cookbook's extended thinking example. With the Anthropic Python SDK, this routing is a dispatch on the `name` attribute of each `tool_use` block in the Claude API response, with arguments coming from its `input` attribute.